Once each morning, the owner of a car-wash chain wants a short list of what the supply-ordering agent did the day before. Nothing needs to appear in real time, so the developer would rather skip long-lived connections. Claude Managed Agents allows this: a session's events can be polled instead of streamed over SSE (server-sent events). In the PHP SDK's beta namespace, `events->list()` returns past events, and `pagingEachItem()` hands them to a `foreach` loop one at a time.

```php
foreach ($client->beta->sessions->events->list($session->id)->pagingEachItem() as $event) {
    echo "{$event->type}: {$event->id}\n";
}
```

Each line shows an event's type, such as `agent.message` or `agent.tool_use`, next to its ID. The streaming Guzzle transporter is needed only for `streamStream()` calls, so this listing runs on the default HTTP client.